**How does an EFS reviewer avoid overlooking a Safety Case on Bedrock?**

Reviewing Safety Cases falls to the party that holds an eligible end customer's bucket and key when Claude is served with Enterprise Frontier Safeguards (EFS) through Amazon Bedrock. For that review to happen, each case has to come to someone's attention. The bucket's setup addresses this with alerts on two locations, and watching only one of them leaves the configuration incomplete. While creating the bucket, its holder configures S3 event notifications for `review-cases/` and for `review-notices/`.